After an upgrade of the Anthropic Python SDK from 0.x to v1, `pip install anthropic[aiohttp]` stops pulling in the `httpx_aiohttp` package. Nothing is missing: v1 carries that package within the SDK, so no separate install is needed. Application code that selects the aiohttp-based HTTP client needs no edit either, and it still does so by passing `http_client=DefaultAioHttpClient()`.